**Q: We've been accused of infringing a utility patent. Will the claude-for-legal triage skill look at whether that patent might be invalid?**

It will list invalidity defenses to consider, but it won't give an opinion on them. The `infringement-triage` skill in Anthropic's ip-legal plugin instructs Claude: "Flag each; do not opine." The defenses it names are anticipation under § 102, obviousness under § 103, the § 112 grounds of written description, enablement and definiteness, and subject-matter eligibility under § 101 (*Alice* / *Mayo*). Alongside those, Claude flags known IPR or PGR outcomes, known prior art and known prosecution history. The defense flags go into the patent mode output, which routes the matter to patent counsel.